**Q: I found SEP-2106 while reading about MCP tool schemas. Can I build my server directly from it?**

Use it for background, and build against the current Model Context Protocol (MCP) specification. SEP-2106, titled "Tools `inputSchema` & `outputSchema` Conform to JSON Schema 2020-12", is a Standards Track proposal created on 2026-01-06, and its status is Final. A Final SEP is kept as a historical record of the design in the form it was accepted. Any change made to the protocol after finalization does not appear in it. The authoritative requirements for tool schemas are in the current MCP specification and its changelog, so check those whenever the exact rule matters to your implementation.